**Brightness at full resolution, color at a quarter**

Raw video from a Zoom meeting keeps brightness apart from color. One full-resolution plane carries the brightness, called luma or Y. Two smaller planes carry color, each at a quarter of the resolution: blue-difference (Cb, named U) and red-difference (Cr, named V). An application that captures raw video with the Zoom Windows Meeting SDK therefore handles three planes per frame. This arrangement is the YUV420 format, also known as I420.